**Q: What database and algorithm problems does Anthropic's sample /performance-optimization command for Claude Code look for?**

The example `performance-optimization.md` in Anthropic's CLAUDE.md guide (November 25, 2025) is a custom slash command, a saved prompt kept in `.claude/commands/`. Under "Database & Data Access" it tells Claude to check for N+1 query problems and missing eager loading, missing indexes on frequently queried columns, inefficient joins or subqueries, missing pagination on large result sets, absent query result caching, and connection pooling issues.

Under "Algorithm Efficiency" it lists time complexity of O(n²) or worse when better exists, nested loops that could be optimized, redundant calculations or repeated work, inefficient data structure choices, and missing memoization or dynamic programming opportunities. The file continues with further areas, including memory management and caching.